Developers at an energy company can log in with their work accounts, but Hannah's LLM gateway turns away the requests that follow. Her gateway is configured to take access tokens, and what arrives from Claude Code is a different kind of token.

With company-account sign-in (Claude Code v2.1.347 or later), the token Claude Code sends to the gateway is an ID token, carried in the `Authorization: Bearer` header. A gateway that accepts ID tokens needs no token-type change.

Since Hannah's gateway needs an access token, she makes two changes. In the managed settings, she adds `bearerTokenType` and `scopes` to `inferenceIdpOidc`, the setting that points Claude Code at the identity provider. At the gateway, she has the token check look for the gateway's own audience, the `aud` value assigned to it, so tokens issued for other applications stay out.